Enterprise Frontier Safeguards (EFS) has terms of its own, and an organization using Claude accepts those EFS terms in order to offer EFS to its end customers. End customers are the organization's customers who use Claude through its product or platform. Among the paths for Claude API user profiles, "Offer Enterprise Frontier Safeguards to your customers" is the one for an organization that accepts the terms and makes this offer.